New hires at a design firm get their Claude permissions from a sync job that reads groups, members, and roles through the Admin API. After the job switches to Claude API version `2026-10-21`, several values that it expects in the responses are missing.

The role-based access control (RBAC) endpoints renamed three fields, and `2026-10-21` responses no longer carry the old names:

| Endpoints | Old name | New name |
| --- | --- | --- |
| RBAC groups: create, list, retrieve, update | `roles` | `role_ids` |
| RBAC group members: list, add, and the response to removing a member | `group_id` | `rbac_group_id` |
| RBAC roles: list, retrieve | `name` | `display_name` |

The sync job should read `role_ids` from each group, `rbac_group_id` from each membership record, and `display_name` from each role. Its offboarding step needs a look as well, because the response to removing a member uses `rbac_group_id`.